**Late reply question: my code answered a tool call just after the server had closed it. The thread flipped to `running`. Did my answer get through?**

It had no effect on the call. In a Claude Managed Agents session with async tools (beta), the server closes a script's call by writing a result with `is_error` set to `true`. Once that has happened, an answer that you send for the call changes nothing about it.

The status change is what misleads people. After such an answer, the thread can still go `running` and then return to idle. That movement isn't evidence that the call used your answer, so check the call's result event to see whether it was closed.